**`error.type` on Anthropic SDK request spans**

`error.type` is the string attribute that describes a failed call on an OpenTelemetry span that the Anthropic SDK emits for a request. Its value depends on the failure:

- The call's error type, for example `rate_limit_error`.
- The HTTP status code, for example `502`, when the error response has no error type.
- `connection_error`, `client_timeout_error`, or `client_error` when the call failed in the SDK.
- `api_error` when the server ended a Messages API stream early.